During a code review at a small research lab, Priya reads a teammate's handler for activity in a session thread on Amazon Bedrock. It checks for exactly one kind of message when a built-in tool returns its output, and she wonders whether some outputs could slip past it.

They could. In the Claude API's beta endpoints for Amazon Bedrock, the result of a built-in tool call can be a `user.tool_result` event or an `agent.tool_result` event, so client code should handle both. A handler that matches only one type ignores results that arrive as the other.

The rule holds for List Session Thread Events and for Stream Session Thread Events:

```
GET /anthropic/v1/sessions/{session_id}/threads/{thread_id}/events
GET /anthropic/v1/sessions/{session_id}/threads/{thread_id}/stream
```

Priya asks her teammate to treat both event types as tool results, whichever of the two endpoints the code reads from.